The Early Reachability Audit in the Claude Security plugin classifies every state-ordering gap by shape. A state-ordering gap arises when a message is processed earlier than the required ordering allows, and the shapes are missing guard, parse before check, and out-of-order or repeated acceptance. Findings name the smallest change that would fix them, such as adding the state guard, but no gates or patches are designed or applied.